**List Plugin Shares (Claude API)**

List Plugin Shares is a beta Organization endpoint of the Claude API that applies to member-owned Plugins. It returns the shares that the Plugin's owner has given, most recently granted first. Each share goes to one of three audiences: every member of the organization, an RBAC Group, or one member.

```
GET /v1/organizations/plugins/{plugin_id}/shares
```